**Check files** is the Inference hooks setting, in beta, that has a Claude Enterprise organization's AI security server give verdicts on uploaded files. It follows role exclusions. When **Check files** is on and a member is left out of inspection through an excluded role, that member's files are not checked either. The size limit that the organization set for files also doesn't apply to that member.